Running a program on a computer and modifying a private copy are both excluded from one category in the GNU General Public License version 3. That category covers every other act that, lacking permission, would bring direct or secondary liability for copyright infringement, and its name is "propagate". A narrower category covers propagation that lets other parties make or receive copies, and leaves out mere network interaction with a user where no copy is transferred. The license calls this narrower act "convey".